Claude Fable 5 is unable to read the thinking blocks that Claude Fable 5.2 writes, although Claude Fable 5.2 reads Claude Fable 5's. A conversation therefore retains its earlier reasoning when it goes from `claude-fable-5` to `claude-fable-5-2` and loses the newer model's reasoning when it goes back. Claude Opus 5.5 has the same limitation: after a router or fallback hands it a Claude Fable 5.2 conversation, the following turns run without those blocks.